An engineer building a lab results dashboard on the Claude API wants Claude to chart experiment data with his favorite plotting library. His reusable instructions begin with a step that installs the library, and that step fails on every run.

Those instructions are an Agent Skill, a package of guidance and optional scripts that Claude loads on demand. On the Claude API, a Skill cannot install new packages during execution. It can use only the packages that come pre-installed and pre-configured. With the Messages API, Skills run in the container of the code execution tool, and that tool's documentation lists the available packages. The engineer should check the list first. If his library appears there, he can drop the install step. If it doesn't, he should rewrite the charting script around a package that does.